# Troubleshooting: `/resume` or a saved session is missing on an SSH host

**Applies to:** Claude Desktop 6.28899.6 or later on Amazon Bedrock, connected to a Linux or macOS host that has saved Claude Code sessions.

**Symptom:** `/resume` isn't available in a new **Code** session on the host, or a session that the user expects isn't offered.

**1. Check where the device sends requests.** They must go straight to Amazon Bedrock. `inferenceProvider` has to be `bedrock` or `mantle`, and `inferenceBedrockBaseUrl` has to be unset or name Amazon's own Bedrock endpoint. A proxy or gateway address hides `/resume`. Identity provider sign-in needs a proxy address, so it doesn't qualify.

**2. If the address is a VPC endpoint, compare it with the app version.** An endpoint for `bedrock-runtime` counts as direct. One for `bedrock-runtime-fips` or `bedrock-mantle` counts with Claude Desktop 7.37095.0 or later.

**3. Look at `sshHostProgramsPreinstalled`.** It must be unset or `false`.

**4. Confirm that the Claude Code engine has a credential on the host.** Either the credential kind is one that works on a remote host, or a launcher (a program that starts Claude Code) is named in the host's managed settings and supplies the credential.

**5. Read the host's Claude Code managed settings, if it has any.** They must hold the session to Amazon Bedrock in one of two ways: an `allowedProviders` list with only `bedrock` and `mantle`, or no such list together with `"parentSettingsBehavior": "merge"`.

**6. If the list appears but one session is absent, consider its history.** Claude Desktop omits a session that contains a reply from another provider, or that was opened under a Claude sign-in at any time.